**I'm on the Python SDK. If I stream, do I lose the tidy JSON response and have to rebuild it from events?**

You keep it. For Resumable Messages (Claude API beta), the SDK gives you a final message, so you read that instead of assembling stream events. It has the same fields as a response without streaming, including `content` and `stop_details`, where a paused turn's resumption token appears:

```python
client = anthropic.Anthropic()

with client.beta.messages.stream(
    model="claude-opus-5-6",
    max_tokens=32768,
    messages=[{"role": "user", "content": "Write a 20,000-word guide to SQL indexes."}],
    resumption={"type": "enabled"},
    betas=["resumption-2026-10-08"],
) as stream:
    response = stream.get_final_message()

print(response.stop_details)
```

Building a response from events, and dropping blocks that close with `incomplete: true`, is the job of clients that parse the stream themselves.